Most of the tokens billed to a wine-pairing assistant are the same cellar list, read again on every turn from the prompt cache. Its developer wants models ranked by that one cost, listed as "cache hits and refreshes" (reading a stored prompt prefix, which also refreshes it).

From cheapest to dearest per million tokens, outside the Haiku family:

- $0.10: Claude Sonnet 5.6, Sonnet 5.5
- $0.20: Claude Fable 5.2, Mythos 5.2, Opus 5.6, Opus 5.5, Sonnet 5
- $0.25: Claude Fable 5.1, Mythos 5.1
- $0.30: Claude Sonnet 4.6, 4.5, 4
- $0.50: Claude Opus 5, 4.8, 4.7, 4.6, 4.5
- $1: Claude Fable 5, Mythos 5
- $1.50: Claude Opus 4.1, Opus 4

The order does not track base input price: Claude Fable 5.2 reads cost less than Claude Sonnet 4.6 reads. Mythos models are limited availability, and Opus 4.1, Opus 4, Sonnet 4.5 and Sonnet 4 are retired.